**Using AWS or Google Cloud and wanting a second model's guidance in Claude Code**

Teams that run Claude Code through Amazon Bedrock, Google Cloud's Agent Platform, or Microsoft Foundry cannot pair their main model with a stronger model that Claude consults mid-task. The similar names matter here: Claude Platform on AWS and Claude Models on Google Cloud (Anthropic managed) do support the pairing, provided Claude Code is at v2.1.300 or later, and the Anthropic API supports it as well. The feature with these limits is the advisor tool, which is deprecated.